Fewer turns and less thinking time on most tasks can make a Claude model with a higher per-token price cheaper per finished task. Anthropic says this is often the case for its more intelligent models, particularly when they run at lower effort levels. A second consideration points the same way: a team that begins with a smaller model may find it harder to tell whether a failure came from the model or from the setup. Both arguments appear in Anthropic's article "Claude models explained: choosing the best model for your use case," dated July 24, 2026.